**Output shape: state it, order it, test it**

An output shape is the form that a prompt asks Claude's answer to take, and using it to lower latency on the Claude API involves three steps. First, state the shape, ideally with an example, so that the model stops narrating its way to the answer. Second, order it so that whatever the user acts on comes first, which makes the early tokens useful. Third, validate it on the eval, because a tighter shape can cut content that the task needs.